A paralegal at a two-person estate planning office has heard that other lawyers share ready-made workflows, but she has no idea which ones to install first. The `legal-builder-hub` plugin, in Anthropic's anthropics/claude-for-legal GitHub repository, handles this with its `cold-start-interview` skill. She starts it with:

```
/legal-builder-hub:cold-start-interview
```

The interview opens with this offer: "I'll help you find and install community legal skills — things other lawyers have built and shared. First, what kind of lawyer are you? I'll recommend a starting pack."

Before the practice profile, a short stage called Part 0 asks two quick questions: who will use the plugin day to day, and which connectors, such as Slack, are connected. According to the skill, these two answers shape how the plugin works, not what it can do.